**Pairing session: giving a Claude assistant search and memory in C#**

Priya and Tomás are extending an assistant that uses the Anthropic C# SDK for the Claude API.

**Tomás:** I want web search, tool search and memory. Do we switch to the beta client?

**Priya:** No. All three are non-beta, so `client.Messages.*` handles them. Each one gets wrapped in a `ToolUnion`.

**Tomás:** I can't recall the tool search class name.

**Priya:** Run `strings ~/.nuget/packages/anthropic/*/lib/*/Anthropic.dll | grep -i <term>` with a piece of the name as the term.

**Tomás:** Found `ToolSearchToolRegex20251119`. Should I write a reflection probe and `dotnet run` it to list the members?

**Priya:** The first compile of a probe is slow, and plenty of environments background it. Just write the code. A bad member gives you `error CS1061: 'X' does not contain a definition for 'Y'` in seconds. One catch with this class is that `Type` must be set explicitly.

```csharp
new ToolUnion(new ToolSearchToolRegex20251119
{
    Type = ToolSearchToolRegex20251119Type.ToolSearchToolRegex20251119
})
```

**Tomás:** Memory looks simpler.

**Priya:** It is: `Tools = [new ToolUnion(new MemoryTool20250818())]`.

**Tomás:** For web search I see two classes.

**Priya:** `WebSearchTool20260318` is the variant with dynamic filtering. It applies to Claude 4.6 and later models, and that includes Fable and Mythos. You add it as `new ToolUnion(new WebSearchTool20260318())`.

**Tomás:** Our second deployment runs on Vertex.

**Priya:** That build needs `WebSearchTool20250305()`. The same goes for older models and for Foundry deployments hosted on Azure.